**Claude Managed Agents: adopting a new model**

In Claude Managed Agents, Anthropic's APIs for building and deploying production agents, an agent is a configuration made up of a model, a prompt, a set of tools and the guardrails around them. Anthropic describes three steps for a team to take when a new model comes out. The team updates its agent to use that model, reruns its evals (the evaluations it uses to check the agent), and ships the improvement. According to Anthropic, the architecture underneath is not touched along the way.